"Check that the shop works" is what Lucía, a product owner, is about to type. She wants Claude to click through her online store, but that sentence gives it no way to tell what to try or when a check has succeeded.

She is using computer use, the feature through which Claude controls a desktop and browser. Three guidelines apply to instructions for it: be specific about what Claude should test or accomplish, provide clear success criteria for each task, and break complex workflows into smaller, manageable steps.

Lucía rewrites her request accordingly:

1. Search for "lamp". Pass if matching products appear.
2. Add the first result to the cart. Pass if the cart shows one item.
3. Open the cart. Pass if the lamp is listed.

She runs these steps in an isolated environment.